A developer looking for the standing rules of a wiki build, or for the shape of its report, will find them in the lead agent's prompt, `lead_system.md`. The baseline analyst is prompted by `baseline_system.md`. The method for consolidating the wiki is split between `analyzer_system.md` and `organizer_system.md`, both of which close with an instructions block that gets filled in by the notebook at the moment it creates the agents. All four sit in `prompts/`, a folder of the knowledge-wiki quickstart in the anthropics/claude-quickstarts repository.